**Get File Metadata on Google Cloud (Anthropic managed)**

On Google Cloud (Anthropic managed), the Claude API's Get File Metadata request is sent to `claude.googleapis.com`. Both the project and the workspace ID are part of the URL, the location is `global`, and `/v1/files/$FILE_ID` follows an `invoke` segment. The bearer token is an access token printed by gcloud.

```bash
curl https://claude.googleapis.com/v1/projects/$ANTHROPIC_GOOGLE_CLOUD_PROJECT/locations/global/workspaces/$ANTHROPIC_GOOGLE_CLOUD_WORKSPACE_ID/invoke/v1/files/$FILE_ID \
    -H 'anthropic-version: 2026-10-21' \
    -H "Authorization: Bearer $(gcloud auth application-default print-access-token)"
```